**`output_config.effort` and thinking settings in a cached conversation**

`output_config.effort` sets the effort level of a Claude API request, and it should stay constant for the life of a conversation that uses prompt caching. The thinking configuration is subject to the same rule. A change to either one between requests is a likely cause of every request missing the cache. A varying `tool_choice` is the third likely cause of that symptom.